Four steps take a user from stating preferences to having a settings file for a Claude Code plugin. Questions come first, asked through the AskUserQuestion tool. The answers are then parsed out of that tool's result. Next, the Write tool creates the settings file, and the last step informs the user of what was made. This ask, parse, write and inform sequence is the structure of `create-settings-command.md`, the example command that Anthropic includes in the plugin-settings skill of its plugin-dev toolkit.